A new sales hire asks Claude for software companies in North America, a request broad enough to match hundreds of businesses. A list that long would be hard for him to work through.

The Prospector usage guide in the Common Room plugin, a partner-built plugin in anthropics/knowledge-work-plugins, sets a rule for large result sets. When a search returns 50 or more results, the guide tells Claude to return the count first and offer a way to narrow the search. Its sample wording is: "I found 500 results. Want to narrow by size or tech stack?" The rule is part of the guide's iterative refinement approach. If he answers with a company size or a technology, the guide has Claude treat that reply as a filter adjustment and not as a fresh search.